# The Verdict Body in Inference Hooks

Inference hooks, available only to Claude Enterprise organizations, let Anthropic call an AI security server, an HTTPS service that the organization runs, before a governed request proceeds. The server answers with a verdict. Both outcomes use HTTP 200 and a JSON body, and the required `action` field distinguishes them.

An allow lets inference or the file proceed:

```json
{
  "action": "allow"
}
```

A deny rejects it and can carry two more fields:

```json
{
  "action": "deny",
  "deny_reason": "This prompt appears to contain customer payment card data, which your organization's policy does not allow.",
  "reference_id": "scan_01HXPT4R9V"
}
```

The two optional fields have different audiences. `deny_reason` is written for the end user, who sees it when the action is `deny`. On a file frame (the request that describes an uploaded file) it might not reach them, and on `allow` it is ignored. It is a string or null of at most 500 characters.

`reference_id` is for the organization's records, and the end user never sees it. It is the server's own identifier for the evaluation: a string or null, at most 50 characters, drawn from `[A-Za-z0-9._:/-]`. Anthropic records it on the denial's `inference_hooks_request_denied` compliance activity. It should be opaque, holding neither request content nor personal data.

Breaking the limits on these two fields does not cost the server its deny. Anthropic truncates a `deny_reason` that is too long, silently drops a malformed `reference_id`, and still honors the `action`.